After a Claude Enterprise organization renames an RBAC Group with the Update RBAC Group endpoint of the Claude API, the response body holds an object describing that group. In the example call, sending the name "Engineering" brings back a group whose `name` is "Engineering". The endpoint sits in the beta organization API, and the type of the object it returns is `BetaRBACGroup`.